Reviewing a port, an open-source maintainer sees that the new code deliberately produces a malformed file, exactly as the old code did. She wonders how that could be the approved answer.

The run1-toml difference report, kept in Anthropic's code-migration-kit-with-claude-code repository, approved just such a choice. Python toml 0.10.2 emits invalid output for nested inline tables, placing a newline inside the inline table:

```
t = { a = { x = 1 }\n, b = 2 }
```

Translation A (rulebook) ported this 1:1. Translation B (scratch) had `dumpInlineTable` return `{ ... }` without the newline, giving valid TOML. The report ruled "rulebook right" under the posture of rulebook section S0, "translating, not improving": match bug-for-bug first, then fix after parity is reached, as Amendment 1 covers. It also noted that B's output is what the library should do.